**How do I decide whether fast mode or hedged requests are affordable?**

*We have a ceiling on spend for our Claude API agent. What numbers should I compare before testing a speed-up that costs money?*

Put two figures side by side: today's cost per task, and what the paid option would add, taken from its current documentation page. Then check whether the total fits your cost limit. Claude Code's `/claude-api latency-optimize` workflow evaluates paid levers such as fast mode or hedged requests this way. If your limit is already set, it asks nothing more and reports whether the lever fits, with its price. The limit applies to total cost per task, so under a no-extra-cost limit a paid lever may still be tried when paired with savings such as a smaller model or fewer output tokens.